Dana runs the backend of an online store whose repository is `shop/`. She starts Claude Code in `shop/api/` and wants to predict which of the four instruction files scattered through the tree Claude has seen before she types her first request.

Claude Code loads these files, named `CLAUDE.md` for persistent instructions and `CLAUDE.local.md` for personal notes, at two different moments. Three arrive at launch, in this order:

1. `shop/CLAUDE.md`, the repository-wide instructions
2. `shop/api/CLAUDE.md`, the instructions for her working directory
3. `shop/api/CLAUDE.local.md`, her personal notes

The fourth, `shop/api/tests/CLAUDE.md`, sits below her working directory, so it waits. Claude Code loads it only once Claude reads, writes, or edits another file in `tests/`. Until then, Dana's testing guidance in that file is not part of Claude's context.